`MaxSessions 1` in a host's `sshd_config` allows one session per SSH connection, and it restricts how Claude Desktop devices reach that host for SSH remote sessions: they can connect only with their OpenSSH client. macOS and Linux devices use the OpenSSH client by default and need Claude Desktop 3.1623.0 or later. Windows devices have to be set to use the OpenSSH client for every host.